**I assumed `HeaderMismatch` only fires when a header and the body disagree. My values match, so why else would I get it?**

Disagreement is only one trigger. In the Model Context Protocol (MCP) Streamable HTTP transport, revision 2026-07-28, header validation failure conditions include these three:

- A required standard header is missing: `MCP-Protocol-Version`, `Mcp-Method` or `Mcp-Name`.
- A header value does not match the corresponding value in the request body.
- A header value contains invalid characters.

If your values agree with the body, check that every required header was actually sent, and that no value carries characters that are not allowed in an HTTP header. A server rejecting the request for any of these reasons answers with `400 Bad Request` and JSON-RPC error code `-32020` (`HeaderMismatch`).